Moving a webhook handler to a new path and leaving a redirect at the old one does not work with Claude Managed Agents. Anthropic will not follow it to the new location, and the very first delivery attempt that meets the redirect switches the endpoint off. Events emitted before someone re-enables it in the Console are never resent. The recorded reason is `auto-disabled: endpoint URL returned a redirect (3xx)`.